Picture a developer several rounds into improving a Claude-powered app who sees a better eval score but cannot say which edit earned it, and who has no log of the earlier attempts. Nothing about the run-edit-rerun mechanics was hard, yet the effort has gone wrong. Tying each effect to its cause and cleanly recording every attempt are the missing habits, and both are among the disciplines that make eval hill-climbing, the `/claude-api hillclimb` workflow, succeed or fail.